More than roughly 10 assets in an IP deadline report is the threshold at which Claude should propose another view of the data; a request from the user triggers it at any size. What gets proposed is a sortable table of the portfolio (jurisdiction, type, next-action date), a timeline of deadlines, and counts of assets that are live, in grace, lapsed or pending. This is the dashboard offer in the report mode of the portfolio skill, in the ip-legal plugin of Anthropic's claude-for-legal repository.